Looking back at earlier runs of a cron-driven agent, or setting up a new recurring job, happens through one interface in Claude Managed Agents. That interface is the Deployments API, a part of the Claude API, and the objects it handles are called scheduled deployments. Python SDK users reach the creation call as `client.beta.deployments.create(...)`. Because scheduled deployments are still a beta feature, the associated beta header value is `managed-agents-2026-04-01`.